**The `cache_control` key beside `type` and `text`**

In manual prompt caching on the Claude API, `cache_control` is the third key of a text content block, a sibling of `type` and `text`. It marks that specific block for caching. Since the key has to live inside a block, a manually cached system prompt is passed as a list of blocks. A Python SDK example:

```python
import anthropic

client = anthropic.Anthropic()

response = client.messages.create(
    model="claude-opus-5-6",
    max_tokens=16000,
    system=[{
        "type": "text",
        "text": "You are an expert on this large document...",
        "cache_control": {"type": "ephemeral"}
    }],
    messages=[{"role": "user", "content": "Summarize the key points"}]
)
```